**How much of Make can Claude reach through the Make plugin? I'm trying to get a sense of its scope.**

The Make plugin for Claude lists 24 tools, and their names group them into five kinds of Make objects: scenarios, connections, data stores, data store records and teams. Each name begins with the object it acts on and follows with the operation, as in `scenarios_run`, `connections_get`, `data-stores_create`, `data-store-records_list` and `teams_list`. Scenarios have the largest group with ten tools. Data stores and data store records have five each, while connections and teams have two each.